A population of 250 is the dividing line for sampling controls that operate on each transaction. At 250 or more items, the recommended SOX test sample is 25 for low risk, 40 for moderate risk and 60 for high risk. Below 250 it is 20, 30 or 40, the same sizes recommended for daily controls, whose expected population is roughly 250. This guidance belongs to the audit-support skill of the finance plugin in Anthropic's knowledge-work-plugins repository.